**Our `charge_invoice` logic lives in our own backend. If I register it as a custom tool on Claude Managed Agents, does Claude end up executing it?**

No. Claude never runs a custom tool itself. In Claude Managed Agents (beta, header `managed-agents-2026-04-01`), a custom tool is a user-defined operation, the counterpart of a user-defined client tool in the Messages API. You specify which operations exist and what they return. The agent's model, for example `claude-opus-5-6`, chooses when and how to call `charge_invoice`, and during the session it emits a structured request for that call. Your backend receives the request, charges the invoice with your own code, and returns the result to the session. Claude then uses that result to continue the task.